Reviewers at your organization could end up with no Safety Cases or Transcripts (readable copies of Claude prompts and responses) if those are directed to a bucket other than the one holding the encrypted safety data. Saving that configuration may go through without delivery ever being assured. The way to avoid this is to pick an identical bucket under **Safety Case and Transcript storage** and **Sealed Safety Data storage** whenever a workspace uses the two together in Enterprise Frontier Safeguards (EFS), which is in beta.